Tax and legal analysis, including the processing of complex contracts and tax documents, is the work behind a Claude-based system described in one of Anthropic's customer case studies. Its parts are a comprehensive Retrieval-Augmented Generation (RAG) architecture, which pairs retrieval of content with generation by the model, AWS Global Cloud Infrastructure for handling the documents, and expert validation to keep accuracy rigorous. The company that built it is Thomson Reuters.